Friday's plan at a used-bookstore marketplace was ambitious: a developer who had never linked Claude to an internal system intended to go straight to the production cluster and expose the pricing server.

A smaller first step exists. MCP tunnels on Claude Platform, a research preview for which you request access, connect a workspace to private Model Context Protocol (MCP) servers. Anyone new to them should begin with the quickstart and get a tunnel working locally before configuring a production deployment. The quickstart is the shortest path to a working tunnel: it uses Docker Compose with a sample MCP server, so the real pricing server stays out of the first attempt.

Once the local tunnel works, the developer moves to production, choosing the Anthropic Helm chart for a Kubernetes cluster or Docker Compose for a VM.